A nursing student on Claude's Pro plan connected her university account last term. Now she wants Claude to read the Hotmail inbox where her landlord and part-time employer write to her, but she finds no way to add a second account. Claude's Microsoft 365 connector holds one Microsoft account at a time. On Free, Pro, Max, and Ultra plans, switching between a work or school account and a personal account means disconnecting and connecting again. After disconnecting the university account, she finds Microsoft 365 in the list, clicks "Connect," chooses "Personal account" in Claude on the web, and signs in. The personal account connects Outlook and OneDrive but doesn't include SharePoint or Teams. Team and Enterprise plans aren't shown the personal account option.